**Q: Our team often settles something in chat and then someone emails the same decision around. What does the Enterprise Search digest do with that kind of repeat?**

It is meant to collapse it into a single entry. Anthropic's Enterprise Search plugin includes a digest skill that scans connected tools such as chat, email, cloud storage and a project tracker, and the skill tells Claude to deduplicate activity that shows up in more than one of them. Your case is the very example it gives: "same decision in ~~chat and email = one entry", where `~~chat` is the plugin's placeholder for whichever chat tool is connected. A decision that was reached in a thread and repeated by email should therefore be listed once.